"The project's all set," the admin told Luis, a new backend developer. He takes that to mean he can start calling Claude through the company's Google Cloud project right away.

A ready project isn't the same as personal access. With Claude on Google Cloud (Google managed), where Google operates the Claude models on Agent Platform (formerly Vertex AI), the identity making the calls needs a role in Identity and Access Management (IAM) that includes this permission:

```
aiplatform.endpoints.predict
```

Agent Platform User, with the ID `roles/aiplatform.user`, is one role that includes it. Each person needs this access for their own account, even after the Agent Platform API is on and the Claude models are enabled.

Luis should get such a role on the project. He also needs to sign in with Application Default Credentials, the credentials Claude Code uses, by running `gcloud auth application-default login`.